Effort guidance for Claude Sonnet 4.6 describes four levels of `output_config.effort`, the Messages API control for token spending:

* `medium` (recommended) offers the best balance of speed, cost and performance, and it suits agentic coding, tool-heavy workflows and code generation.
* `low` serves high-volume or latency-sensitive workloads, such as chat and non-coding use.
* `high` (the default) is for complex reasoning, where quality counts for more than speed or cost.
* `max` is for tasks that need the absolute highest capability with no constraints on token spending.